GO, CAUTION, or NO-GO: before a branch or PR (pull request) is deployed, one of these three recommendations, with reasons attached, can come from Claude through the Rootly plugin. The verdict rests on four inputs, namely the diff, the evidence from review and testing, the rollout safeguards, and incident context held in Rootly. The skill that produces it is called deploy-check.